The User entity in the sample user-management API prompt from the appendix of Anthropic's guide "Scaling agentic coding across your organization" is defined field by field, each with its type and constraints. The primary key is a UUID, the email is unique and validated, the password is hashed with bcrypt, and role and status are enums with defaults.

```
{
  id: "UUID primary key",
  email: "unique, validated email address",
  password_hash: "bcrypt hashed password",
  first_name: "required string, 2-50 characters",
  last_name: "required string, 2-50 characters",
  role: "enum: 'user' | 'admin', default 'user'",
  status: "enum: 'active' | 'inactive' | 'suspended', default 'active'",
  email_verified: "boolean, default false",
  last_login: "timestamp, nullable",
  created_at: "timestamp, auto-generated",
  updated_at: "timestamp, auto-updated"
}
```